Two co-owners of a bike shop disagree. Tomás wants to hand all customer communication to an AI assistant and stop looking at it. Lena wants to keep writing every message by hand, even though it eats her evenings.

Neither extreme matches how generative AI such as Claude works best. The best applications pair human and AI strengths. The person contributes judgment, creativity, and oversight, and the AI contributes speed and scale. For the shop, that means Claude can quickly draft a large batch of replies and announcements, while Lena and Tomás decide what to say, add the ideas only they would have, and review the drafts before anything goes out. The review matters because generative AI has known limits, including hallucinations, in which it invents plausible details that are not real.